**The same review ritual every morning**

Before each code review, Yuki runs a git command, pastes the output into Claude Code, pastes the team's style guide after it, and asks Claude to consider everything carefully. She keeps the steps in a sticky note.

A custom slash command, a user-written command file under `.claude/commands/`, can hold the routine. Claude Code 1.0.30 (June 24, 2025) gave custom slash commands three abilities that match her steps: running bash output, @-mentioning files, and enabling thinking with thinking keywords. Her command can bring in the git output, @-mention the style guide, and include a thinking keyword.

The file's location shapes the name she types. Version 1.0.45 (July 10, 2025) restored namespacing by subdirectory, so `.claude/commands/frontend/component.md` became `/frontend:component` instead of `/component`.